After workshops, facilitators snap pictures of crowded whiteboards, and a startup wants to return two things: typed notes and a tidy redrawn picture of the board. The developer is evaluating Claude Haiku 4.5 for both.

The typed notes fit. Claude Haiku 4.5 accepts text and images as input, so a whiteboard photo can go in alongside written instructions. The redrawn picture does not fit, because Claude Haiku 4.5 outputs only text. The model can describe the boxes and arrows in words, and some other part of the app would have to draw them.

The text response can run up to 64K tokens on the synchronous Messages API. To avoid hard-coding that number, the app can query the model's limits and capabilities programmatically with the Models API, which is useful if it later moves from this legacy model to Claude Haiku 5.5.